A second-year law student named Tobias is planning his study schedule before exams and needs to know which case dates are urgent and which can wait a few weeks.

The report from the legal-clinic plugin's /deadlines skill (anthropics/claude-for-legal) sorts deadlines into five urgency groups. Overdue items come first, flagged for immediate attention, with a column for days overdue. Next are deadlines due today or in the next 3 days, then those due in 4-7 days, then those due in 8-14 days. The last group covers anything beyond 14 days, and it shows only a count.

Tobias has a hearing about three weeks out, so it sits inside that count. To see the details, he expands the horizon:

```
/deadlines --report --horizon=30
```